**Runbook: narrowing an agent's MCP tools in one live Claude Managed Agents session**

*Situation.* An agent reaches Linear through its MCP (Model Context Protocol) server, the standardized route to third-party services such as Linear, GitHub or Asana. The server was declared in `mcp_servers` at agent creation, and an `mcp_toolset` entry in `tools` granted its tools. You now want one particular session limited to a single Linear tool.

1. **Wait for `idle`.** `sessions.update()` replaces `agent.tools` and `agent.mcp_servers` only while the session has that status.

2. **Write the narrower toolset.** Switch the server's tools off with `default_config`, then switch the chosen one back on in `configs`:

```json
{
  "type": "mcp_toolset",
  "mcp_server_name": "linear",
  "default_config": { "enabled": false },
  "configs": [
    { "name": "<tool name as the server reports it>", "enabled": true }
  ]
}
```

3. **Check the entry's fields.** Use the bare tool name. Besides `name` and `enabled`, the only accepted field is `permission_policy`. Do not add `type`, and do not copy over web settings from `web_search` or `web_fetch`, such as `allowed_domains`.

4. **Send the whole list.** The call replaces `agent.tools`, so include every other tool that the session should keep.

5. **Know the scope.** The new list is an override for this session alone. The agent object keeps its original configuration.

*Out of scope.* This procedure cannot swap credentials. The `vault_ids` field, which attaches the vault that holds the server's OAuth credentials, is create-only, so a different vault requires a new session.